**What does `@builtin` mean in a plugin ID, and why did my lookup fail?**

*I passed an ID ending in `@builtin` to `claude plugin details` and got a different "not found" message than usual. Which marketplace is that?*

An ID that ends in `@builtin` names one of the plugins built into Claude Code, as opposed to one installed from a marketplace. When you pass such an ID to `claude plugin details` and Claude Code doesn't find that plugin, it replaces the usual not-found text with this message:

```text
Plugin "<name>@builtin" not found. To see the built-in plugins, run `claude plugin list`, or /plugin in a session.
```

Run `claude plugin list` in your shell, or `/plugin` inside a session, to see the built-in plugins. The `Built-in plugins:` group in `claude plugin list` requires Claude Code v2.1.332 or later.